A cleanup job at Dmitri's company removes old agent sessions every night. A separate monitor, which follows live session activity, sees its connection end and reconnects again and again, waiting for activity that never arrives.

Managed Agents on the Claude API (beta) announces this case with a `session.deleted` event, emitted when a session has been deleted. The event terminates any active event stream, and no further events will be emitted for that session. It has three fields: `type` (`"session.deleted"`), `id`, and `processed_at`, the timestamp when the session was deleted.

Dmitri changes the monitor to treat this event as final. In Python, with each event parsed from JSON into a dictionary:

```python
def should_keep_watching(event):
    return event["type"] != "session.deleted"
```

When the function returns `False`, the monitor records `processed_at`, drops the session and does not reconnect.